To have a Windows user's file transfers pass through a host's SFTP service in a Claude Desktop SSH remote session, the device can connect with the app's built-in SSH client, at the cost of support for less of the user's SSH configuration. The alternative behaves differently: with the device's OpenSSH client and a login that prompts for a PIN or one-time code, attachments and similar transfers can bypass SFTP. That bypass exists in Claude Desktop 4.23118.0 and later on Windows.